A portfolio manager reviewing a drafted quarterly update on a footwear company asks which documents had to be in hand before the numbers could be trusted. The earnings-analysis skill in Anthropic's financial-services repository, part of the earnings-reviewer plugin, marks three primary materials as required for an earnings update.

The first is the earnings press release, which supplies the reported numbers. The second is the company's SEC filing, either the quarterly 10-Q or the annual 10-K. The third is the transcript of the earnings call. Other items, such as the investor slides or a supplemental data file, are gathered only if available, so the manager can check a draft against these three first.